The initiating-coverage skill in Anthropic's financial-services repository, which writes equity research initiation reports in five tasks, handles earlier outputs differently depending on the session. Within the same session, outputs are automatically available to subsequent tasks. In a different session, the user has to reference previous outputs explicitly, as in the skill's two examples:

```
"Use Task 3 with the model from yesterday at [path]"
"Use Task 5 with the research document at [path]"
```